**Q: I only want the connectors that are switched on, so I added a filter, and now I get `too_many_connectors`. We don't have that many connectors. What's going on?**

```bash
curl "https://api.anthropic.com/v1/organizations/connectors?enabled=true" \
    -H 'anthropic-version: 2026-10-21' \
    -H 'anthropic-beta: ce-connectors-2026-09-16' \
    -H "Authorization: Bearer $ANTHROPIC_API_KEY"
```

With the `enabled` filter, the Claude API's List Connectors endpoint can return `too_many_connectors` (HTTP 400) because the organization has more connector tool restrictions than the endpoint can filter by. In that case the count of restrictions is the cause, not the count of connectors. Tool restrictions are the limits that the owner sets on what members may allow for each tool.

Sending the same request again will not help. The error message says whether listing without `enabled` will. The Connectors API is in beta and is available only to Claude Enterprise organizations without HIPAA readiness enabled.